An executive assistant arranges her director's office days as well as her own. The director's plans shift often: a morning visit stretches into a full day, or the trip is dropped entirely. The assistant wants to reserve seats for both of them and adjust them without fuss.

The Robin (Workplace) integration, which connects Claude to the Robin workplace platform, lets a user book a desk for themselves through Claude in plain language. Booking for a colleague is also possible, but only if the user has delegate permission. The assistant needs that permission before she can reserve a desk for the director.

Once a booking exists, she can extend, shorten, move or cancel it through Claude. A longer visit calls for extending the booking, and a dropped trip calls for cancelling it. According to the listing, Claude confirms before booking, changing or cancelling anything.